Priya maintains a small web shop and keeps finding stray debug prints in the JavaScript that Claude helps her write. She wants a reminder at the moment one is added, and she would rather start from a working sample than a blank file.

The hookify plugin, in the GitHub repository anthropics/claude-plugins-official, includes such a sample. Hookify creates hooks from lightweight markdown files that define a pattern to watch for and a message to show when it matches, so there is no `hooks.json` to edit. The example file is:

```
plugins/hookify/examples/console-log-warning.local.md
```

It defines a rule named `warn-console-log`, which warns when a `console.log` statement is being added. Priya can also have hookify write a rule from a plain instruction:

```
/hookify Don't use console.log in TypeScript files
```

Hookify rules need no restart and take effect on the very next tool use.